**Is there a way to ask Claude business questions about data I keep in Zoho Analytics?**

Yes, the Claude marketplace lists a plugin named Zoho Analytics for that purpose. Its listing sums up the job in one line: "Turn natural language into data insights." In practice, that means a question phrased in ordinary words is the starting point for the analysis.

The listing names three things the plugin lets users do with Zoho Analytics: analyze BI (business intelligence) data, visualize trends, and answer complex business questions. The listing page on claude.com has an "Add to Claude" link. The server behind the plugin, the Zoho Analytics MCP Server, is labeled Beta.